**Adding an instruction without reprocessing the conversation**

One extra sentence in the top-level `system` field of a Claude Messages API request produces a different hash, and the request loses its prompt cache hit on the system prompt and on all cached messages that follow. To avoid that cost, leave the field alone and put the instruction after the existing history. Earlier content stays unchanged and is read from cache, while the new entry alone counts as fresh input. The feature is the mid-conversation system message, a `messages` entry with `"role": "system"`, available on models including Claude Opus 5.6 and Claude Sonnet 5.6.